Amazon Bedrock (bedrock-runtime) lists these Claude models for Messages API threshold compaction, a beta that summarizes older context when input tokens reach a trigger:

| Family | Versions |
| --- | --- |
| Claude Opus | 5.6, 5.5, 5, 4.8, 4.7, 4.6 |
| Claude Sonnet | 5.6, 5.5, 5, 4.6 |
| Claude Haiku | 5.5 |
| Claude Fable | 5.2, 5.1, 5 |
| Claude Mythos | 5.2, 5.1 |

Claude Mythos 5 is not among them, although Amazon Bedrock, the other Bedrock entry, does list it.